A courier cooperative's nightly job puts away finished dispatch conversations without trouble, but it fails whenever it tries to put away just one strand inside a conversation. The job calls Claude Platform on AWS, and its IAM role was granted `ArchiveSession`. That action authorizes one route, `POST /v1/sessions/{id}/archive`, which archives a whole session. Archiving a single session thread, at `POST /v1/sessions/{id}/threads/{id}/archive`, is authorized by `UpdateSession`, so the role needs that action too.

The job's other steps each have their own action:

| Step | Action | Route |
| --- | --- | --- |
| Start a session | `CreateSession` | `POST /v1/sessions` |
| List sessions | `ListSessions` | `GET /v1/sessions` |
| Delete a session | `DeleteSession` | `DELETE /v1/sessions/{id}` |

Granting `UpdateSession` also permits sending events and changing session resources.